**Q: My take has always been that people skip fact-checking AI because it doesn't occur to them. Does Anthropic's research on Claude users back that up?**

Not for the group it studied. In the September 2026 Anthropic Education Report "How people check Claude's work", the surveyed Claude Academy participants broadly knew that verification was called for. The hard part was carrying it out in areas outside their expertise. Their self-rated confidence (n=95, 5-point scale) fit that picture: knowing when to verify averaged 3.9, above judging correctness at 3.7 and judging completeness at 3.5. This was consistent with the interview finding that lack of domain expertise was the biggest barrier to discernment, the vetting of AI output for accuracy and relevance. The sample skewed experienced, so newer users may differ.